Which control, at what time, until what end date if there is one, and from whose account: Anthropic stores each of these when someone attests to a security control in claude.ai. For an automatic or information-only control, Anthropic sometimes, though not always, adds a copy of the value that the control had at the moment of attesting. Together with the attestation's value, these items are the fields of a Security posture attestation, stored as a separate part from its written comment.